**Q: We moved our research bot from Claude Fable 5 to Claude Fable 5.1 at `low` effort, and it calls our search tool less. I assumed the two would behave the same. Do we have to raise effort for the entire conversation?**

They differ here. With effort set to `low`, Claude Fable 5.1 reaches for search or retrieval tools less readily than Claude Fable 5 does, and it answers from memory more often. You don't necessarily need a higher level throughout. Effort can be changed mid-conversation, and in some cases the easiest remedy is to raise it only on the turns where the model skips a needed lookup. In other cases, a system prompt instruction that pushes the model to verify names by searching helps.